**Which Bedrock sessions are using a particular memory store? Is there a lookup for that?**

Use the `memory_store_id` query parameter on the beta List Sessions endpoint for Managed Agents on Amazon Bedrock (`GET /anthropic/v1/sessions`). It returns the sessions whose resources contain a `memory_store` with the memory store ID you pass:

```
GET /anthropic/v1/sessions?memory_store_id=memstore_01Wf3kQ8tZxB2mVr7HcJ4aNd
```

Pass the ID of the memory store itself, which begins with `memstore_`. A session's `resources` entry for an attached store shows two IDs, and the other one, the resource `id` beginning with `sesrsc_`, identifies the resource and not the store.